**Excluding a linked rules file in Claude Code: which path to match**

A rule shared through a symlink has two paths: the one that appears under `.claude/rules/` and the target that the link points to. This is true when the single file is linked and when its whole directory is. In Claude Code versions earlier than v2.1.239, an exclusion worked only if its pattern matched the target. From v2.1.239 on, matching either of the two paths is enough. The pattern goes in `claudeMdExcludes`, the setting that lists instruction files to skip.